Set Workspace Rate Limits, the beta organization endpoint of the Claude API at `POST /v1/organizations/workspaces/{workspace_id}/rate_limits/{rate_limit_id}`, sets or clears a workspace's rate-limit overrides, and its changes take effect within about an hour. The response shows the targeted group's entry with the request already applied, but the new limits may take up to roughly that long to come into force.